Which sites, how many requests, and which origins for links: these are the three dimensions along which a developer concerned about data exfiltration can constrain Claude's web fetch tool on Claude Platform. Sites are confined to known safe domains with `allowed_domains`. The request count per turn is bounded with `max_uses`, with the caveat that Resumable Messages, a beta feature, lets a turn resumed by resumption token overshoot it. Client-side tool results are excluded as link origins with `url_sources`. A fourth choice is to leave web fetch disabled altogether.